**First check when a project report misbehaves**

Before looking for the cause of an error or an odd row in a report by project or project tag, update your tooling: if you reach the Usage and Cost Analytics API through an SDK or the `ant` command-line tool, make sure it is the newest version. Reporting by project and project tag is still a beta feature of Claude Platform, and the beta header that identifies it is `analytics-usage-cost-2026-08-24`.